**Q: I'm sending our customer the Cloud Storage setup steps for their Enterprise Frontier Safeguards bucket. Are they supposed to work through the whole page? And who do they go to when something breaks?**

They do only the Google Cloud steps, and they use the Terraform file and the `terraform` commands that you give them from the Claude Console. Everything else on that setup page is your job as the platform. If something fails, the customer brings it to you.

Tell them both points when you hand over the materials, so they know which steps to leave alone and whom to contact. This division applies to a Google Cloud Storage bucket that your customer holds under Enterprise Frontier Safeguards (EFS), which is in beta on Claude Platform.